In the Claude API's context editing beta, the `clear_thinking_20251015` strategy (thinking block clearing) is configured through one option, `keep`. This option states how many of the most recent assistant turns hold on to their `thinking` blocks. Two forms are valid:

- `{type: "thinking_turns", value: N}`, where N must be greater than 0, keeps thinking from the last N turns.
- `"all"` keeps every thinking block.

The default is `{type: "thinking_turns", value: 1}`. Requests that use the strategy need the beta header `context-management-2025-06-27`.